"Make the rules answers better" is the whole ticket handed to a developer on a board-game rules helper that runs on Claude. Nobody has ever scored the helper. There are only a few complaints from players and a prompt that several people have edited.

Starting `/claude-api hillclimb`, the flow that improves an app round by round against a fixed eval, would be premature. When asked whether an eval script exists, the honest answer is no, and the flow stops at that point, because hill-climbing without an eval is just editing and hoping. The step that fits is `/claude-api build-eval`, which creates the way to measure the helper. The developer returns to hill-climbing once two things exist: a script that runs, and a baseline number showing how the current prompt scores before any change is made.